**Two copies of an agent after moving it into a file**

A team builds a Managed Agents agent in the Console, later writes a file with the same configuration, syncs it, and finds two agents. The outcome would be identical had the original come from an SDK call or from `ant beta:agents create`. The file was treated as a new resource, and the earlier one was left unmanaged. The cause is a limit of the Anthropic CLI's `ant apply`: resources created by any other route cannot be adopted.